Priya, a veterinary nurse, only wants private chats with her new bot and is puzzled that Discord gives her no way to message it.

Discord doesn't allow a DM (direct message) to a bot unless the two share a server, so the bot for the Claude Code Discord plugin has to be invited to one. In the Discord Developer Portal, Priya opens **OAuth2** → **URL Generator**, selects the `bot` scope and chooses **Guild Install** as the integration type. The plugin's setup lists these bot permissions: View Channels, Send Messages, Send Messages in Threads, Read Message History, Attach Files and Add Reactions. She then opens the **Generated URL** and adds the bot to any server she belongs to.

For DM-only use she technically needs zero permissions. Enabling them now saves a return trip if she later wants the bot in guild channels, meaning channels on a server.